**Q: I sell through Wix Stores and my sales feel lower than they should be. Is there anything for Claude that can look at my shop and tell me what's going wrong?**

Yes. The Claude marketplace (claude.com/marketplace/plugins) lists a plugin called "WiX Stores Sales & CRO - Automations.app". Its listing describes the main job as auditing a Wix Stores URL to find what is costing the store sales. CRO in the name stands for conversion rate optimization. The plugin is made up of ten skills, and the listing has an "Add to Claude" button. It also notes that results may recommend a free signup for Poptin's own service or mention Poptin's paid plans.